A maintenance lead took a conveyor out of service for its scheduled servicing, exactly as planned, and worries that the morning numbers will show those hours as lost running time against her team. Under the OEE reference of the Claude for Manufacturing daily-production-report skill, they should not. Availability is run time divided by planned production time, and a scheduled PM (planned maintenance) window is excluded from that denominator. It is not counted as a stoppage. The reference lists counting planned downtime as downtime among four denominator traps, and gives its reason: treating the window as unavailability punishes a plant for doing maintenance correctly.